**Structured outputs plus effort for brief, well-reasoned answers**

Structured outputs on the Claude API constrain a response to a JSON schema sent in `output_config.format`, and the effort setting controls how much the model thinks. Use the two together when a task needs deep reasoning but only a brief output. Prompting for a shorter answer is a poor fit there because it shortens the reasoning as well. The first request with a new schema takes longer, so keep the schema stable.